The second question to a wine cellar inventory bot got no handling at all: the client had quit before any bottle lookup ran. Its developer had moved from the simple streaming loop to the reference custom tool loop in Claude Managed Agents (beta) for Python, and kept the old order of listening first and sending second.

The two patterns need opposite orders. With the simple synchronous loop, the stream from `client.beta.sessions.events.stream(session.id)` is opened before the `user.message` event is sent. With the async reference loop, the `user.message` is sent first and the loop starts afterwards.

The reason is how the reference loop begins. It reads the session history, and if the last turn there is over, it ends at once. The bot's first answer was such a finished turn. Sending the new `user.message` before starting the loop fixes this. The reference loop needs Python 3.11+ and `anthropic` 2.19.0+.